A knitting-pattern assistant on Claude Sonnet 5.5 forgets its stitch arithmetic mid-chat. The developer records real sessions, then plans to blank out what customers typed and park the files in the repo.

Both ideas fail. Claude Sonnet 5.5 has preserved thinking: each `thinking` block's `signature` records the `system` prompt, the `tools` and every earlier message, and the Claude API requires a match when the transcript comes back. That check compares bytes. A masked word changes those bytes, and the measurement no longer describes what the app really sends. A capture is therefore the conversation exactly as the end users had it, and it can't be redacted.

The protection comes from how the files are handled. They live outside the repository, or version control ignores them. They are never committed, and they are deleted when the diagnosis is finished.